**Picking global or regional routing for Claude on Bedrock**

*An architect drafting team guidelines writes:* I want a one-line rule for our engineers on Amazon Bedrock (`bedrock-runtime`): when do Claude calls go global, and when regional?

The deciding question is whether data residency or compliance requirements apply to the application. If they do, a regional endpoint (also labeled CRIS) is required, since it guarantees that data is routed through specific geographic regions. If they don't, use a global endpoint, which is the recommended option. Global routing sends each request dynamically to a region that has capacity available, which gives maximum availability and uptime, and it works best where data residency is flexible. In practice the choice is the model ID prefix: `global.` for global, or a geography such as `us.` for regional, provided the model offers it.